**Walkthrough: the agent built in "Claude in Microsoft Foundry: Tool Integrations in Practice"**

The claude.com webinar "Claude in Microsoft Foundry: Tool Integrations in Practice" deals with five tools as they work on Claude in Microsoft Foundry hosted on Azure: web search, web fetch, tool search, structured outputs and the MCP connector. Part of the session is a build of a single agent, and that agent does five things.

1. It picks the right tool, using tool search to make the choice.
2. It searches the web.
3. It pulls in a document.
4. It calls an external tool through the MCP connector.
5. It returns a result whose shape is set with structured outputs.

The fourth action connects to another of the webinar's topics. For Claude in Microsoft Foundry hosted on Azure, the scoping of the MCP connector controls what data leaves the user's Azure environment, and the session explains how that control works.

Setup is treated from two angles. One is confirmation: after learning how tool search, the MCP connector, web search, web fetch and structured outputs work, viewers are shown how to confirm that their own setup is correct. The other is a set of setup checks meant to get all five tools running correctly the first time.